# Help desk Q&A: SSH remote sessions from Claude Desktop on Windows

**What does Claude Desktop use to connect to my SSH host?**
On Windows there are two possibilities: an OpenSSH client on the device, or Claude Desktop's own built-in SSH client. The app's SSH client settings apply on Windows too.

**Why does my new host behave differently from my old ones?**
The two may be using different clients. Starting with Claude Desktop 4.16336.0, the default for a newly added host is the device's OpenSSH client, while a host that the device was already connecting to continues with the built-in client. Before that version, every host defaulted to the built-in client.

**My PC has no usable OpenSSH client. How do I get one?**
Add the Windows optional feature named **OpenSSH Client** and install any pending Windows updates. Installing Microsoft's newer OpenSSH build is the alternative. Check the version again afterward, then quit Claude Desktop and reopen it.

**Will my existing hosts switch to the client that I just installed?**
An administrator moves them by setting the `sshTransport` key to `system-openssh`.

**A new host is refused and no SSH prompt appears. What could be wrong?**
Windows may be refusing to start Claude Desktop's sign-in helpers: `claude-ssh-askpass.exe`, `claude-ssh-broker.exe`, and `claude-ssh-proxy.exe`. Without them, `ssh` can't show prompts and turns down a host whose key isn't on record. The application control policy has to allow all three by the publisher `Anthropic, PBC`, for any product name and any file version. A folder-based rule doesn't last, because each update puts the helpers in a different folder.